A team that wants Claude Code to carry its expertise and workflows has two installation paths: placing folders by hand in `~/.claude/skills`, or using plugins from the `anthropics/skills` marketplace. Version control is the way to pass the folders among teammates, and Claude loads them automatically whenever they fit the task. Developers building custom agents get matching support in the Claude Agent SDK. The folders, which hold instructions, scripts, and resources, are Agent Skills.